**The `'project'` and `'user'` setting sources in the Claude Agent SDK**

Setting sources control whether the Claude Agent SDK loads CLAUDE.md, the file of persistent context and instructions for Claude. The `'project'` source loads `CLAUDE.md` or `.claude/CLAUDE.md` from the working directory, and the `'user'` source loads `~/.claude/CLAUDE.md`. The `claude_code` system prompt preset plays no part in this loading. In TypeScript, this option enables the project level:

```typescript
settingSources: ["project"]
```